Tomás builds internal dashboards for a chain of bike shops. He wants each environment's card to show a readable title, a short blurb and the team's own labels, and he wonders what happens when nobody wrote a blurb. The `anthropic_beta_environments` data source of the Anthropic Terraform provider gives him four attributes on each entry in `items`.

`id` is the environment identifier, in a form such as `env_...`. `name` is the human-readable name. `description` is a user-provided string and is null when unset, so his card needs a fallback. `metadata` is a Map of String holding user-provided key-value pairs, which suits the labels.

```hcl
output "cards" {
  value = { for e in data.anthropic_beta_environments.all.items : e.id => {
    title  = e.name
    blurb  = e.description == null ? "No description" : e.description
    labels = e.metadata
  } }
}
```